**Self-test: true or false on streaming with the Claude TypeScript SDK**

These statements concern `@anthropic-ai/sdk`. The tool runner is the beta helper `client.beta.messages.toolRunner`, which loops over turns and calls each tool's `run` function.

**1. A tool defined with `betaTool()` has its input checked against its JSON Schema at runtime.**
False. The runner performs no runtime validation for `betaTool()` tools, so validation belongs inside `run`.

**2. Unparseable tool-input JSON makes the streaming `for await` loop reject.**
True. Put the loop in try/catch, rethrow anything that is an `Anthropic.APIError`, and otherwise re-issue the turn with `client.beta.messages.toolRunner({ ...runner.params })`. Cap the number of consecutive failures.

**3. A plain text answer truncated by `max_tokens` makes the runner fail.**
False. With no tool call in the turn, the truncated text is returned as the final message.

**4. The loop should carry on after a `stop_reason` of `schema_enforcement_failed`.**
False. That value calls for stopping, and so does `refusal`. Read `stop_reason`, the reason a turn ended, from the result of `finalMessage()` on every turn.

**5. On version 0.121.0, application code must restart the runner after `pause_turn`.**
False. From 0.121.0 onward the runner resumes `pause_turn` on its own.

**6. Returning `new Response(stream.toReadableStream())` from a server sends the browser only the answer text.**
False. All events are forwarded, thinking and tool calls among them. Send just the text when users shouldn't see the rest.

**7. The browser can consume that relayed stream without an API key.**
True. `MessageStream.fromReadableStream(res.body!)`, imported from `@anthropic-ai/sdk/lib/MessageStream`, offers `.on("text")` and `finalMessage()`, and no custom wire format is required.